Managed Agents is an offering on the Claude Platform that takes over infrastructure work developers previously did themselves when building agents. Anthropic's description of its Code w/ Claude 2026 session on the product lists four parts of that work: secure infrastructure, state management, permissioning, and reworking agent loops for every model upgrade. The description says these items used to consume development cycles and that Managed Agents "now handles that layer for you."